**A realistic mock for a unit test**

Lucía is a QA engineer at an insurance-tools startup. She is testing code that removes stored secrets, and she does not want the test suite to delete anything real, so she needs a faithful fake reply.

The code under test calls the Claude API's beta Delete a Credential endpoint, `DELETE /v1/vaults/{vault_id}/credentials/{credential_id}`. A successful call returns HTTP status 200 with a JSON body like this one:

```json
{
  "id": "vcrd_011CZkZEMt8gZan2iYPQfSkw",
  "type": "vault_credential_deleted",
  "vault_credential_id": "vcrd_011CZkZEMt8gZan2iYPQfSkw"
}
```

Lucía sets her mock to status 200 and pastes in that body. She keeps `id` and `vault_credential_id` equal, as they always are, and writes her assertion against `vault_credential_id`, because `id` is deprecated.